**Q: Writing a migration checklist from Claude Opus 5.6 to Claude Fable 5.2. Should "rework thinking config" and "rework `tool_choice`" be on it?**

Neither Messages API rule is new on that path. Claude Fable 5.2 keeps adaptive thinking always on and doesn't support forced tool use (`tool_choice` of `any` or a named `tool`), but these aren't changes for code coming from Claude Opus 5.6. The same is true when you start from Claude Opus 5.5, Claude Fable 5.1, or Claude Mythos 5.1.

That covers only those two rules, so the checklist may still need other items. For example, a conversation that switches from Claude Opus 5.6 to Claude Fable 5.2 loses its earlier reasoning, and Claude Fable 5.2 returns a 400 error when a request fails the prefix check on edited history.